**We're reviewing caching for a tool-using agent on the Claude API: huge fixed system prompt, messy history. What layout holds up best?**

Use two mechanisms together. Put one explicit `cache_control` breakpoint on the last block of the static system prefix, and add the top-level `cache_control` field so automatic caching follows the growing conversation tail:

```json
{
  "cache_control": {"type": "ephemeral"},
  "system": [
    {"type": "text", "text": "<static agent instructions>", "cache_control": {"type": "ephemeral"}}
  ]
}
```

The explicit marker gives the expensive shared part a guaranteed read point that survives whatever happens later in `messages`. Because tools render before the system prompt, it caches both. The top-level half applies only where automatic caching is available, since other models and platforms reject the field. If you need the 1-hour TTL, set `ttl: "1h"` in both places.